**Why a Slack channel falls back to the workspace's Claude Tag value**

After a Terraform apply, a Slack channel may start following its workspace's value for a Claude setting that the channel used to set itself. This happens when the configuration omits the setting: Terraform clears it, and inheritance takes over. A channel's reply mode is the only setting that survives omission. The cause is that each Claude Tag channel or workspace resource in Anthropic's Terraform provider (beta, Claude Enterprise only) describes the full settings of its target.